Minutes ago, an Owner approved a new cloud provider for the team. Sofia, a machine learning engineer, launches Claude Code with that provider and wonders whether the older list stored on her laptop will lock her out.

The list is `allowedProviders` in server-managed settings, the policy configured in the claude.ai console on Team and Enterprise plans. Claude Code keeps a cached copy and fetches fresh settings in the background at launch. If a session's provider isn't on the cached list, Claude Code can wait for that fetch and check again before refusing. If the fetch fails, the session is refused.

Sofia has nothing to edit locally, but the fetch must succeed, which takes network access to `api.anthropic.com`. On v2.1.285 or later, a list set on the machine also combines with the server-managed list.